**Capping one Workspace's spending in the Claude Console**

A Claude Console organization can hold a single Workspace to a smaller monthly amount than the organization's own limit; only amounts below that limit are accepted. Without a specific value, the Workspace takes the organization's limit, and the default Workspace cannot be capped separately at all. The control is "Change limit" under Monthly limit, reached by selecting the Workspace at platform.claude.com/settings/workspaces and clicking "Spend limits".